A contractor is designing a tool that turns handwritten greenhouse logs into database rows. The plan is Claude Fable 5.2 with replies held to a fixed JSON schema, so no cleanup code is budgeted. The tool will run in the client's existing organization, which uses CMEK (customer-managed encryption keys).

Holding replies to a schema is the structured outputs feature, and on Claude Fable 5.2 it is not available in a CMEK organization. The limit follows the organization, so a prototype that succeeded in the contractor's own non-CMEK organization says nothing about the client's.

Before building further, the contractor should confirm which organization will make the production calls. To stay on `claude-fable-5-2` there, the design has to drop structured outputs and parse and validate the model's replies in application code.